`GET /v1/sessions/{sid}/threads/{tid}/stream` is the stream endpoint for a single thread in a Claude Managed Agents session, where `{sid}` is the session ID and `{tid}` is the thread ID. It is beta-gated and needs the managed-agents beta header. The path has no `events` segment: `/threads/{tid}/events/stream` does not exist. The `/events/stream` suffix belongs only to the session-level stream, `GET /v1/sessions/{id}/events/stream`. A wrong path on a stream URL returns a 404.